**Q: We're moving our JavaScript app to TypeScript a few files at a time. I figured the code-migration skill from Anthropic's Claude Code Migration Kit is the right tool for that. Is it?**

No. The skill's description excludes incremental JS→TS adoption, saying that it "needs no machinery", and it also excludes single-file conversions. The code-migration skill is meant for requests to migrate, port or rewrite a codebase from one language to another, such as "migrate this to Rust", "port our Python CLI to TypeScript" or "should we rewrite this in Go?". It also applies when someone asks for a migration feasibility assessment.